The `thinking-binding-controls-2026-08-01` beta header is one of three things needed for the Claude API to drop thinking blocks that screenshot pruning invalidated on a model with preserved thinking. The other two are request settings:

```json
{
  "thinking": {
    "type": "adaptive",
    "block_binding": {"prefix_mismatch_behavior": "drop_block"}
  }
}
```

Send all three on the first pruned computer use request and every later one. `"drop_block"` doesn't work when `thinking.type` is `"disabled"` or `"between_tools"`. With one of those types, on a model that accepts it, remove every `thinking` and `redacted_thinking` block after the earliest pruned screenshot instead.